**Searching only a company's blog**

A content marketing tool should find posts from one site's blog, not its store pages. In Claude Managed Agents (beta header `managed-agents-2026-04-01`), a domain in a `web_search` list (`allowed_domains` or `blocked_domains`) can carry a path suffix. The Python entry in the agent toolset's `configs` looks like this:

```python
{"name": "web_search", "allowed_domains": ["example.com/blog"]}
```

The path cannot include spaces, `?`, `#`, or any of the characters `$ , | ^ !`. Only `web_search` permits paths, and a `web_fetch` domain with one is rejected.

Plain hostnames remain the preferred form for search as well. The search provider treats a path suffix as a URL pattern rather than a strict host rule. If the blog has its own subdomain, such as `blog.example.com`, list that hostname instead.